Ahmed fixes a bug in how anthropic-sdk-typescript handles a message request. His edit sits in the stable `create` path, and he is ready to call the work done until a maintainer asks where else the same code exists.

The repository's CLAUDE.md covers this among the rules the Claude SDKs share. Stable and beta are parallel copies, both in the generated types and in the hand-written helpers over them. When a contributor changes one, they check whether its stable or beta twin needs the same change.

The ways to create a message are copies too. Behavior added to `create` usually belongs on the streaming, parsing, and tool-runner entry points. Ahmed checks the beta twin of his change and then those entry points, including the hand-written `stream()`, `parse()`, and `toolRunner()` in `src/resources/beta/messages/messages.ts`.